**Jotform Sign in Claude: An Overview**

Jotform Sign is a plugin listed in the Claude marketplace. It lets a person create, share, and edit e-signature documents right inside Claude. An e-signature document, which the plugin's listing also calls an e-sign or signable document, is one that its recipients sign electronically.

The work happens in two stages. In the first, the user writes a simple prompt in natural language, and the plugin generates an agreement, a form, or another signable document from it. In the second, the user keeps talking to Claude to customize the result. Four things can be adjusted through conversation: the fields in the document, its recipients, the order in which they sign, and the workflows around it.

Once a document is ready, it can be sent for signature. The Jotform Sign listing describes these e-signatures as secure and legally binding, and it states that documents can be signed and completed from any device.

The listing also says what kind of work the plugin suits. It names contracts, onboarding paperwork, consent forms, and other documents that require signatures, and its stated appeal is that they can be made "without starting from scratch." On speed, the listing claims that contracts, agreements, forms, and approval documents can be created in minutes.